To specify which desktop extensions are allowed in Claude Desktop, enable the desktop extension allowlist. This control applies to the extensions that Anthropic's desktop Claude app supports. Instructions for both steps, switching it on and then using it, are in a single Claude Help Center article, "Enabling and using the desktop extension allowlist," filed in the Desktop extensions group of the Claude Desktop collection.